**Add RBAC Group Member (Claude API, beta)**

Add RBAC Group Member is the beta Claude API endpoint that adds a User to an RBAC Group in a Claude Enterprise tenant. It is a POST request to the group's `members` path:

```
POST /v1/organizations/rbac_groups/{rbac_group_id}/members
```

The endpoint does not work on every group. For groups provisioned by an identity provider, which have source type `"scim"`, membership cannot be modified via the API.